A volunteer building a web app for a neighborhood book club wants everyone's face on screen at once, in a grid. One member joins from an old phone, and the volunteer needs to know whether that device can show several people, and how many.

Two methods on the media stream in the Zoom Video SDK for Web answer this, according to the partner-built Zoom plugin's reference. `stream.isSupportMultipleVideos()` checks whether gallery view is possible. `stream.getMaxRenderableVideos()` returns the maximum number of videos that can be rendered.

```javascript
const multipleVideosSupported = stream.isSupportMultipleVideos();
const maxRenderable = stream.getMaxRenderableVideos();
console.log('Can render up to', maxRenderable, 'videos');
```

The `stream` object is what `client.getMediaStream()` returns after `client.join()`. When `isSupportMultipleVideos()` is false, as on mobile Safari or lower-end devices, the reference advises degrading gracefully.